# `prefix_mismatch_behavior` applies per request

The Claude API does not remember `thinking.block_binding.prefix_mismatch_behavior` from one request to the next. If you use `"drop_block"` (beta header `thinking-binding-controls-2026-08-01`) to discard thinking blocks invalidated by a change earlier in the history, on a preserved-thinking model such as `claude-sonnet-5-6`, include it in every later request of that conversation:

```json
{"thinking": {"type": "adaptive", "block_binding": {"prefix_mismatch_behavior": "drop_block"}}}
```

Fixing your code doesn't repair a conversation already saved with the change in it, so store the setting alongside that conversation.